The maintainer of a team chat bot is adding a morning message that summarizes yesterday's Claude Code activity for each customer's engineering channel. In code review, a colleague notices that the bot's outgoing requests carry nothing that says which application sent them.

Integrations built on the Claude Code Analytics API should set a User-Agent header, which helps Anthropic understand usage patterns. The example format gives an application name, a version and a URL: `User-Agent: YourApp/1.0.0 (https://example.com)`. The maintainer substitutes the bot's own details and sends the header alongside the others:

```bash
curl "https://api.anthropic.com/v1/organizations/usage_report/claude_code?\
starting_at=2025-09-08" \
  -H "anthropic-version: 2026-10-21" \
  -H "x-api-key: $ANTHROPIC_ADMIN_KEY" \
  -H "User-Agent: YourApp/1.0.0 (https://example.com)"
```

The request still needs Admin API credentials, supplied here as a Console Admin API key in `x-api-key`.